**Worked example: a blood pressure endpoint through Sections 9.1 and 9.2**

Suppose a superiority trial is being drafted with Anthropic's clinical-trial-protocol skill, from the anthropics/life-sciences repository. Its primary endpoint is the skill's own continuous example, "Mean change from baseline in systolic blood pressure at 6 months."

*Hypotheses.* The null hypothesis typically says there is no difference between intervention and control on this endpoint, and the alternative says there is one. Superiority testing is typically two-sided at alpha 0.05. Had the trial been a non-inferiority design, the alternative would claim non-inferiority to control, typically tested one-sided at 0.025.

*Assumptions.* The protocol gives the expected mean difference X, citing 2-3 similar trials, and the common standard deviation Y. It names a two-sample t-test or ANCOVA adjusting for baseline, power (typically 80%), a 1:1 allocation unless a different ratio is specified, and the resulting N per arm and in total.

*Dropout.* To allow for loss to follow-up, withdrawals and missing data, the template shows:

```
Adjusted N = N / (1 - dropout rate)
Adjusted N per arm = [n_per_arm] / (1 - [dropout]) = [adjusted_n_per_arm]
Total enrollment: [adjusted_n_total]
```

The dropout rate is typically 15% and is backed by similar trials. With a hypothetical 85 per arm, 85 / (1 − 0.15) = 100 per arm, or 200 across two arms.

*Sensitivity.* N per arm is recalculated three times: with effect size X * 0.8, with effect size X * 1.2, and with standard deviation Y * 1.2. The template concludes that the sample size is robust to moderate deviations, and it warns that the study may be underpowered or overpowered if the true effect size or variance differs substantially from the assumptions.